A trainer at a health plan is drawing up a one-page guide for reviewers who will turn assessed requests for advance approval into finished decisions. He wants to list the stages in order so that trainees know where their input comes in.

The Decision & Notification subskill of the Prior Authorization Review Skill, a Claude Code skill in Anthropic's anthropics/healthcare repository, runs in five steps:

1. Load the assessment from `waypoints/assessment.json`.
2. Confirm or override the recommendation.
3. Generate decision-specific content.
4. Create the decision waypoint file, `waypoints/decision.json`.
5. Display a final summary.

The trainer can mark the second step as the point where reviewers decide. Claude asks them there whether to accept the recommendation, and the content generated in the third step is based on the final decision. The skill produces draft recommendations that require review by appropriate professionals.